**I'm new to this. Our export books one total hours number per operation, with setup and run together. What does the backflush check in Claude for Manufacturing do with that?**

It leaves the row as `recorded` and explains why. The backflush check in the plugin's data-consolidate skill looks for operation hours that were posted from the routing's standard rather than measured. Its comparison against the routing uses actual run hours divided by quantity completed. A lumped figure with no setup and run split cannot be checked against a run standard, which is the routing's run time per unit. The skill has Claude say so in the row's `confidence_reason` field. For such a row, `recorded` therefore comes with a note that the comparison could not be made.